Evaluations and model coverage are the two countable items in the testing section of Anthropic's checklist for Agent Skills, which are bundles of instructions that Claude reads from a `SKILL.md` file when they become relevant. The evaluation item asks for at least three to be created, so three is a floor and more are fine. The model item asks for the Skill to be tested with Haiku, Sonnet and Opus, all three of them. Both boxes should be ticked before the Skill is shared.